A backend developer writes one request template for every model in his benchmark and wonders whether the smallest model can take the same reasoning settings as the others. According to the sweep guide of the eval-audit-and-sweep skill ("Picking the Right Model" workshop, Code with Claude), as of early 2026 it could not. `claude-haiku-4-5` did not accept adaptive thinking, so its "thinking on" cell used this value, the one place `budget_tokens` was still required:

```json
{"type": "enabled", "budget_tokens": 4096}
```

`claude-haiku-4-5` also had no effort parameter. Effort was sent as top-level `output_config: {"effort": ...}` for the Sonnet and Opus models only, which in that grid were `claude-sonnet-4-6` and `claude-opus-4-7`. A `max` effort level existed, but it was model-specific, then available only on Opus 4.6, so the guide left it out unless the user asked for it.